`await client.messages.batches.list({ limit: 20 })` resolves to a single page of results in the Anthropic TypeScript SDK, not to the full list. The page object keeps its items in `data` and has two convenience methods: `hasNextPage()` reports whether another page exists, and `getNextPage()` retrieves it.

```typescript
let page = await client.messages.batches.list({ limit: 20 });
console.log(page.data);

if (page.hasNextPage()) {
  page = await page.getNextPage();
  console.log(page.data);
}
```

Only `getNextPage()` is awaited.